An overnight agent play-tests a mobile game, tapping through levels and noting bugs. By morning its conversation is very long, each reply is slow to begin, and the closing bug report stops before it is complete. The developer's workaround pastes the partial report back with a plea to carry on.

Two Messages API features on Claude Platform match these symptoms. Message threads give long-running agents a faster time to first token, which is the wait before output starts. The gain shows especially in long conversations, and it comes from sending only the new messages on each request.

Resumable Messages replaces the paste-and-plead step. It continues a long response from where it stopped, using a resumption token. Threads concern what the agent sends on each turn, while resumption concerns finishing one lengthy response such as the bug report.